**Q: Support ticket quotes three IDs: `mem_...`, `memver_...`, `memstore_...`. Which is which?**

They are the three objects behind memory in Claude Managed Agents (memory stores are in public beta), and each prefix also tells you the scope:

| Prefix | Object | Scoped to |
| --- | --- | --- |
| `memstore_` | Memory store | The workspace |
| `mem_` | Memory | One store |
| `memver_` | Memory version | One memory |

The store is the collection that persists across sessions and gets attached through `resources[]`. A memory is one text file inside it, addressed by `path`. A version is an immutable snapshot recorded for one change to that memory. For the ticket, `memstore_...` says which collection, `mem_...` says which file, and `memver_...` says which change to it.